**Check where your data is stored before automating plugin rollout**

Before building a pipeline that adds plugins to Claude Tag Bundles, which equip Claude with tools in Slack channels and workspaces, confirm that the organization is allowed to make those additions. Being a Claude Enterprise organization gives access to the beta Claude Tag API, but some organizations still can't add plugins with it, among them ones that keep their data outside the US. They fall under the label "organizations with restricted changes." Such an organization may also find that a plugin it drops from a Bundle can't be restored.